**Q: Our research preview MCP tunnel never needed an entry in our Claude Enterprise IP allowlist. Can I assume the migrated install won't either?**

That assumption fails once the install uses a connect token, the credential listed in the **Connect tokens** section of a tunnel's page in claude.ai. Your organization's IP allowlist applies to connect tokens, so an install that uses one needs an allowlist entry.

The old tunnel worked without an entry because the allowlist doesn't limit where a research preview tunnel's token works. Check the allowlist before you start migrating, and make sure an entry covers each install that will use a connect token.